An on-call administrator is paged because a job in a self-hosted sandbox failed. She needs to know which session it belonged to and whether an API request or something else caused the failure.

The `anthropic.environment.work` OpenTelemetry span, emitted once per work item by the CLI and by the Anthropic SDK in Python, TypeScript, and Go, answers both questions through string attributes:

- `anthropic.environment.id` is the environment ID.
- `anthropic.environment.work.id` is the work item ID.
- `anthropic.session.id` is the ID of the session that the work item belongs to.
- `error.type` describes the failure.

If a request ended the handling, `error.type` repeats the `error.type` of the failed request's span. Any other failure gives `client_error`. She reads the session from `anthropic.session.id`, and when the error value came from a request, she looks for the request span that carries the same value.